An engineer on a travel-booking chatbot set up the Claude SDK to resend declined requests to a backup model. In testing, a declined request comes straight back to the user. No error appears, and no second attempt is ever made. The backup list has models in it, so he suspects a bug.

The first thing to check is which method the code calls. Client-side fallback, the beta SDK middleware on Claude Platform that retries a refused request on listed fallback models, acts only on calls to the beta Messages method. A call outside the beta namespace passes through the middleware untouched, so its refusal is never retried. The fix is to route the chatbot's requests through the beta method, such as this one:

```
client.beta.messages.create
```

Any code path in the chatbot that still calls a non-beta method will keep returning refusals without a retry.